**Lecture notes: the permission ladder from read-only to full access**

Four of the five AWS managed IAM policies for Claude Platform on AWS can be studied as rungs, where each step adds actions. All five apply to `Resource: "*"`.

1. `AnthropicReadOnlyAccess` is the base: `Get*`, `List*` and `CallWithBearerToken` (API key authentication).
2. `AnthropicInferenceAccess` adds `CreateInference` and `CountTokens` for synchronous work, and `CreateBatchInference`, `CancelBatchInference` and `DeleteBatchInference` for batches. No managed policy that can run inference is narrower. This rung still excludes creating or deleting files, workspace mutation, and management of skills, user profiles, encryption keys and telemetry destinations. Claude Managed Agents writes are excluded as well: create, update, archive, delete, process and rotate.
3. `AnthropicLimitedAccess` adds every Claude Managed Agents action, for agents, sessions, environments, vaults, memory stores, webhooks and self-hosted environment work. It also adds `AssumeConsole`, the Claude Console action, though only under a condition. An application that calls models and also creates sessions or updates agents belongs on this rung.
4. `AnthropicFullAccess` is the top, granting `aws-external-anthropic:*`.

The fifth policy, `AnthropicSelfHostedEnvironmentAccess`, is off the ladder. It serves self-hosted sandbox workers.

Read access stays constant across rungs 1 to 3. Each of those policies includes the `Get*` and `List*` wildcards, which open every API resource apart from those under Safety Cases. Stepping down from rung 3 to rung 1 removes write and inference actions but hides nothing. Reducing what a principal can read means leaving the ladder and replacing the managed policy with a custom policy that names only the needed actions.